Designing a database table for a birdwatching app, a developer needs to know which columns to create for the species notes Claude writes in bulk, including token counts per note.

The Message Batches API delivers results as a `.jsonl` file. Every line is its own valid JSON object and holds the result of one request in the batch:

```jsonl
{"custom_id":"my-first-request","result":{"type":"succeeded","message":{...}}}
```

`custom_id` is the label given to the request at creation, and `result.type` states the outcome. For a `succeeded` result, `message` carries fields such as `id`, `role`, `model`, `content`, `stop_reason`, `stop_sequence` and `usage`. The text sits in `content`, in blocks like `{"type":"text","text":"..."}`. Token counts sit in `usage` as `input_tokens` and `output_tokens`.

A sensible table keys on `custom_id` and lets the message columns be empty, because an `errored` request creates no message.